An outline that opens with an Introduction, moves to The Creative Lenses, and then presents The AI Fluency Framework belongs to a Claude Academy course for creative work. From there it continues with The Inner Loop and The Outer Loop, followed by a part called "Putting it all together", and it finishes with "Conclusion and badge". These seven headings make up the structure of the course titled "AI Fluency for creative work".